**Hi! I ran the bug-forwarding action in the email-agent demo without saying whether the bug could be reproduced. Will engineers be told it's *not* reproducible? That would be misleading.**

They will see "Unknown", not "No". The handler of the `forward_bugs_to_engineering` action template (TypeScript, anthropics/claude-agent-sdk-demos) gives the optional `reproducible` parameter a default of false when it reads the parameters:

```typescript
const { emailId, priority, affectedFeature, reproducible = false } = params;
```

The line in the forwarded email's body is built from this template text:

```
**Reproducible:** ${reproducible ? "Yes" : "Unknown"}
```

A true value prints "Yes". Leaving the parameter out prints "Unknown", and so does passing false explicitly, so the email reads the same in both of those cases.